Two similar strings turn up in a code review at a travel-itinerary writing company: an old module requests `org:billing_attribution` and a newer one requests `billing:attribution`. The reviewer asks whether they are interchangeable.

They aren't. In Claude Platform OAuth, which is in beta and can change, `org:billing_attribution` is deprecated and `billing:attribution` is the scope to use for billing a customer's Claude organization.

Travel agencies that approved the old scope also need their own disconnect path. Sending such a connection's access token as `token` to `https://auth.claude.com/v1/oauth/revoke` ends that one token and leaves the connection in place. To end the connection, the app sends `connection_id` (an `ocon_` ID) or `user_profile_id` (a `uprof_` ID). Even after the connection has ended, an access token issued under the deprecated scope might keep working until it expires.